A backend engineer named Tomasz is reviewing a colleague's setup and finds one claim puzzling: Claude sends authenticated requests to a shipping API from a Claude Code cloud environment, yet supposedly never holds the key. He asks where the key gets attached.

The colleague is using network secrets, a Claude Code feature for storing an API key or token on a cloud environment. The key is added by Anthropic's agent proxy, and this happens after the request has left the session's virtual machine (VM). Because the key joins the request at that later point, it stays outside the VM. There is also a condition: the proxy adds the key only if the request goes to a host that the user listed. For the shipping calls to carry the key, the colleague has to list that API's host.